**If I hook Coupler.io up to Claude, I'm the one who decides how often the data gets refreshed, right?**

Yes. Coupler.io's Claude marketplace listing says that Coupler.io keeps your data fresh based on the schedule you create, so the refresh timing is in your hands. The listing divides the work in two: Coupler.io handles updating the data on that schedule, and Claude delivers on-demand reports and insights whenever you need them. The feature appears under the heading "Always stay up to date." Note that the freshness it describes is tied to a user-created schedule, while the reports themselves are something you request from Claude at the moment you want them.